**Runbook: denied tool calls rise in Claude Code auto mode**

In auto mode, Claude Code can have a classifier review a tool call. From v2.1.301, the OpenTelemetry event `claude_code.tool_decision` reports the outcome in `classifier_verdict`, which holds the classifier's verdict or the reason Claude Code denied the call when no verdict came. Plan mode calls carry the attribute too when the classifier reviews commands in plan mode. Start by counting recent events for each of its four values.

**`"allow"`** needs no action. The classifier approved the call.

**`"unavailable"` is up.** The request to the classifier failed, so Claude Code denied the call. Look for rate limits, timeouts and connection errors. If you use server-side classifier review, this value also marks calls denied because the server returned no safety verdict.

**`"no_verdict"` is up.** The check did run, but it produced no usable verdict, and the call was denied for that reason. Don't report these calls as unsafe, since the denial carries no such finding.

**`"block"` is up.** The direct reading is that the classifier blocked more calls. Before accepting it, consider an outage. A check that fails partway through can also finish as `"block"`, which means a partial classifier outage may appear as extra blocks while the `"unavailable"` count stays flat. A normal `"unavailable"` count therefore doesn't rule out a classifier problem, and the blocked calls are worth inspecting one by one. With `OTEL_LOG_TOOL_DETAILS=1`, the event's `tool_parameters` attribute shows which command was rejected.